Logs sitting in S3, Datadog, a database or behind a logging endpoint offer higher fidelity than any other source of eval inputs for a Claude application. Being reachable today does not make them suitable, though. A retention policy might require deleting them, or they might hold personally identifiable information (PII) that cannot be stored in a repository. Both questions need answers before any sample is pulled, and `/claude-api build-eval` describes this step as confirming that the source is usable in practice.